Copy the message word for word when linking a cloud account in Anthropic's Verification Portal goes wrong and you plan to ask for help. If the portal says “Account limit reached”, for example, that exact text goes in the request. Next to it, put the cloud account's ID and your organization's name. Those three items are what to include when contacting your Anthropic account team or Anthropic support about a Claude Platform linked cloud account.